**The iterator from `client.beta.organization.users.list(limit=10)`**

`users.list(limit=10)` in the Anthropic Python SDK gives an iterator over the members of an organization, served by the Claude Admin API. A `for` loop over it does not stop at the tenth member, because the iterator fetches further pages by itself and `limit` controls only how large each page is. Every yielded user carries `id`, `email` and `role`.

```python
for user in client.beta.organization.users.list(limit=10):
    print(f"{user.id}: {user.email} ({user.role})")
```